Hoping for a smaller bill, the developer of a job-matching agent wants old search results wiped from the conversation as soon as each vacancy is handled. The Claude API feature for this is context editing, which clears stale tool results, but frequent clearing has a price.

Every clear costs a cache write: part of the conversation is written to the prompt cache again instead of being read from it. In Anthropic's issue-triage measurements, on an earlier model without preserved thinking, context editing did not save money. It added 73% to the cost of the short, 20-issue run and changed nothing on the long run, where compaction saved 32%.

If the job-matching agent does use context editing, it should clear in a few large batches instead of after each vacancy, and the developer should compare total run cost with and without it.